**Troubleshooting: a message that cites an uploaded file has started failing**

*Applies to:* the Claude Files API through the Anthropic C# SDK.

*Symptom.* A `client.Messages.Create` call worked earlier and now fails. Its user message points to an uploaded PDF through a document block like this one, where `meta` is the `FileMetadata` returned by the upload:

```csharp
new UserMessageParam
{
    Content = new List<ContentBlockParam>
    {
        new DocumentBlockParam { Source = new FileDocumentSource { FileID = meta.ID } },
        new TextBlockParam { Text = "Summarize this document." },
    },
}
```

*One cause to check.* The file may have expired. The Claude API fails a message when the file that it references is past its expiry.

*How to check.* Look at `ExpiresAt` on the file's `FileMetadata`, which holds the expiry time:

```csharp
Console.WriteLine($"{meta.ID} {meta.ExpiresAt}");
```

Through `client.Files` with no beta header (SDK 12.41.0 or later), a `null` value tells you that the file has no expiry, so the cause lies elsewhere. Requests that still send the older `files-api-2025-04-14` header behave differently: they receive the field only when an expiry was set.

*Fix.* There is no way to adjust the expiry of an existing file, because the `ExpiresInSeconds` value given at upload is final. Upload the document again with `client.Files.Upload`, pick a lifetime that covers the period in which messages will cite it, and put the new `ID` into `FileID`.